**A request that fails after the history was cleaned up**

Between two calls to Claude Fable 5.1, an agent removes a stale reminder from an early turn. That removal alters the past conversation, and the thinking blocks following it are no longer valid. Code of this kind, or an error containing `bound to a different conversation`, points to the same remedy: send previous turns back as they were and put anything new after them. The practice is called keeping the conversation history append-only.